**Thinking between tool calls on the Claude API**

Thinking between tool calls is reasoning that Claude does in the middle of a tool loop, the series of requests in which Claude calls tools and receives their results. With a supported model such as Claude Opus 5.5 (`claude-opus-5-5`), thinking can occur after one call and before the next, so an agent can reason about each step as it works. These tokens are billed as output tokens. Every request in the loop has its own `max_tokens`, a hard limit on thinking and text together, and a limit set too low cuts off the answer.